An unfinished Claude turn may still be continued even though its latest response came back without a resumption token. Consider a response whose `stop_reason` is `server_timeout` and whose `stop_details.resumption` type is `unavailable`: there is no token to resume with, yet the work is incomplete. This differs from a stop reason such as `end_turn`, where the turn simply ends. Continuing the tokenless turn is one of the two subjects of Resumable Messages troubleshooting, and repairing a failed request is the other. Resumable Messages is in beta on the Claude API under the header `resumption-2026-10-08`.